# Comparing `api_key`, `auth_token`, and `profile` in the Anthropic Terraform Provider

A provider block in the Anthropic Terraform provider (public beta) can name its credential through one of three arguments. Each conflicts with the other two. What they mean depends on `platform`, the argument that selects where resources are managed.

| | `api_key` | `auth_token` | `profile` |
| --- | --- | --- | --- |
| Holds | An API key or Admin API key | A bearer token; a Google access token on `google_cloud`; an API key on `aws` | The name of an `ant` CLI or workload identity federation profile |
| Marked sensitive | Yes | Yes | No |
| Platform limits | Not available on `google_cloud` or `bedrock` | Not available on `bedrock` | Applies only on `anthropic` |
| Conflicts with | `auth_token`, `profile` | `api_key`, `profile` | `api_key`, `auth_token`, `base_url` |

Environment variables can supply the first two. `ANTHROPIC_API_KEY` sets the key, with `ANTHROPIC_AWS_API_KEY` taking its place on `aws`. `ANTHROPIC_AUTH_TOKEN` sets the token when the platform is `anthropic`. A block that sets `profile` uses that profile and ignores both `ANTHROPIC_API_KEY` and `ANTHROPIC_AUTH_TOKEN`.

The `base_url` argument, which holds the API base URL and can come from `ANTHROPIC_BASE_URL`, shares the limit of `profile`: it applies only when `platform` is `anthropic`.

The kind of credential also affects `workspace_id`. An API key without a workspace scope acts in the workspace that this argument names, while any other organization-level credential calls for omitting it. Credentials for a different workspace cause the provider to stop.